**Q: What does `ip-renewal-watcher` do, and what if it misses a deadline?**

`ip-renewal-watcher` is an agent described in the closing note of the cold-start-interview skill, the setup interview in the ip-legal plugin of Anthropic's claude-for-legal repository. According to that note, the agent watches the portfolio register, the YAML file (`portfolio.yaml`) that holds your IP registrations, and flags upcoming renewal deadlines against your cadence.

For a missed flag, the note's advice is to "treat a missed flag as a register gap to close." In other words, if a renewal came up without the agent flagging it, you should treat the portfolio register as incomplete and close that gap.